A backend developer at a travel company dreads gluing his two search engines together. He expects a tangle of special cases in which the calling code must know the internals of each engine.

Claude Academy's course Building with the Claude API avoids that tangle in its RAG (retrieval-augmented generation) pipeline by giving both Python classes nearly identical APIs. `VectorIndex`, for semantic search with embeddings, and `BM25Index`, for lexical search, each have an `add_document()` method and a `search()` method. Because the two look almost the same from outside, wrapping them in one `Retriever` class is straightforward, and the pieces are not tightly coupled. The developer should expose those two methods on each engine, and the wrapper can then treat them alike, as the `Retriever` does when adding a document:

```python
for index in self._indexes:
    index.add_document(document)
```